Oliver is staffing a distributed engineering team and has finalists living in three different cities. His first thought is to ask Claude for one salary figure for the job title and use it for everyone. The `/comp-analysis` skill in Anthropic's HR plugin advises otherwise in its first tip: "Always specify location for benchmarking."

The reason it gives is that markets such as San Francisco, Austin and London are very different. Location is also one of the skill's five key variables, described as geographic pay adjustments, and Claude is told to include location adjustments in its output. The skill's own sample question shows the form: "What should we pay a Senior Software Engineer in SF?" Oliver would follow that pattern and name the city each time he benchmarks the role.